**I assumed the Apollo.io connector for Claude only lets me look people up by job title. Is that the limit?**

No, title is one of four criteria that the Apollo.io listing in the Claude marketplace names for people searches. The connector searches Apollo's database for people by title, seniority, location, and time in role, the last meaning how long someone has held their current position. Apollo, which its listing calls a B2B sales intelligence and sales engagement platform, therefore lets a Claude user look for people by how senior they are, where they are located, or how long they have been in the job, as well as by title.